**I dug up an old project and every call to `claude-3-7-sonnet-20250219` fails. Is my code broken?**

The model itself is gone. Claude Sonnet 3.7 (`claude-3-7-sonnet-20250219`) was retired on February 19, 2026, and all requests to it return an error. Retrying the same model ID won't help. The recommended upgrade is Claude Sonnet 4.6, so point the project at that model.

If the old project is research that depends on Claude Sonnet 3.7 specifically, there is a separate route: researchers can request ongoing access through the External Researcher Access Program.